MSApps Java LSP is a plugin listed in the Claude marketplace and made by MSApps. According to its listing, it gives Claude real-time code intelligence for Java, covering four things: compile errors, go-to-definition (locating where a symbol is defined), find references (locating where a symbol is used) and type info. The plugin supplies these through the Eclipse JDT Language Server, which is also known by the short name jdtls.